**Just show me the opening Python call. Caching on, diagnostics on.**

Here it is with the Anthropic Python SDK and `claude-opus-5-6`:

```python
import anthropic

client = anthropic.Anthropic()
SYSTEM = "You are an AI assistant analyzing a large document. <document>...</document>"

r1 = client.beta.messages.create(
    model="claude-opus-5-6",
    max_tokens=1024,
    cache_control={"type": "ephemeral"},
    system=SYSTEM,
    messages=[{"role": "user", "content": "Summarize section 1."}],
    diagnostics={"previous_message_id": None},
)
```

Two arguments do the work. `cache_control={"type": "ephemeral"}` enables prompt caching, and `diagnostics` opts the request in to cache diagnostics, the Claude API feature that identifies where consecutive requests diverge. `previous_message_id` is `None` because a first turn has no prior message to compare against. The call goes through `client.beta.messages`. Hold on to `r1`, since the next turn passes `r1.id` as its `previous_message_id`.